For the first week of tuning a Claude-powered commit-message writer, a developer sat beside the terminal reading every edit. For a second project, a throwaway regex explainer, he only cares about the outcome. He asks whether one process can serve both habits.

Eval hill-climbing, the loop that reruns a fixed eval after each change to the app, offers two modes. By default, the round's change is applied and he reviews the result afterward, which suits the regex explainer. In the alternative mode, each round's diff is shown for a yes/no before the round runs, which matches how he watched the commit tool. The choice is made during plan approval and recorded in the loop's state file, `_state.json`, under `approve_each_round`. Apply-then-review looks like this:

```json
{ "approve_each_round": false }
```